**What happens before drafting: the pia-generation sequence**

Several stages come before any writing in the pia-generation skill, which belongs to the privacy-legal plugin in Anthropic's claude-for-legal repository and drafts Privacy Impact Assessments (PIAs).

**First, the house style.** Claude is told to read `## PIA house style` in this file:

```
~/.claude/plugins/config/claude-for-legal/privacy-legal/CLAUDE.md
```

It supplies the team's PIA trigger, the structure template taken from the seed PIA (the team's reference assessment), the usual depth, and the sign-off authority.

**Next, research into whether a PIA is needed.** This stage can pause. When the legal research tool's coverage is thin, Claude states how many results came back and offers four choices: broaden the query, try a different research tool, search the web, or flag the point as unverified and stop. Web results would be tagged `[web search — verify]` and should be checked against a primary source before anyone relies on them.

**Then, the intake opens with "what and why."** Claude gets answers from the product team in conversation rather than through a form. It asks what the feature, product or change is, what problem it solves for users, and exactly which personal data fields it touches; a reply of "user data" does not count. It also asks whether any collection is new and what the processing consists of: storage, analysis, sharing or automated decisions.

**After the regime-specific legal checks, "who and where."** These questions cover internal access by engineers, support or analysts, and any vendors, partners or analytics providers. They also cover the storage location and region, whether the infrastructure is new or existing, and the retention period, including whether the data has a deletion schedule or lives forever.